**Shortest query for attestations that stopped applying by themselves?**

*Security posture, events already in our SIEM. Also, what do we do with a hit?*

Two conditions on the activities from the Compliance API Activity Feed are enough:

```sql
type == "org_security_control_attestation_updated"
AND action == "lapsed"
```

The sample is in no particular query language, so translate it into your SIEM's syntax. Each match is an attestation that ended automatically, because the control's check result or current value differs from the one the attestation was saved on. Treat the hit as a prompt to review the control that the activity names. A `lapsed` activity can come late, so run the rule over activities stored since its last completed run, chosen by when you stored them and not by `created_at`.